**Q: Any prompting trick for really dense charts? I send PDFs through the Claude API, and the simple graphs go well, but the complicated ones need help.**

Have Claude lay out the data before it answers. For very complicated charts and graphs, the Claude Cookbook recipe "Working with charts, graphs, and slide decks" (March 3, 2024, with code that uses `claude-sonnet-5-5`) suggests the instruction "First describe every data point you see in the document". The recipe says that this elicits improvements similar to traditional chain-of-thought prompting, in which a model works through intermediate steps before its final answer. Put the instruction in the text block that follows the PDF's `document` block in your Messages API request:

```python
{
    "type": "text",
    "text": "First describe every data point you see in the document. Then tell me which year had the highest revenue.",
}
```